**I log `usage` from the final response after my agent answers a question. A colleague says that undercounts the thinking for the turn. Is she right?**

She is, whenever the turn involved tool calls. In a Claude API tool loop, one assistant turn can span several requests: two lookups in sequence followed by the answer make three. The last response covers only one of them. Start counters at the beginning of each turn and add `output_tokens` and `thinking_tokens` after every request.

In Python, with `send()` as your function that calls `client.messages.create` and returns the response:

```python
output = thinking = 0
while True:
    response = send()
    output += response.usage.output_tokens
    if details := response.usage.output_tokens_details:
        thinking += details.thinking_tokens
    messages.append({"role": "assistant", "content": response.content})
    if response.stop_reason != "tool_use":
        break
    # run the tool calls and append their results here
print(f"Turn: {output} output tokens, {thinking} for thinking")
```